Three setups must show progress and guard against timeouts on Claude Opus 5.6: clients that wait for text, LiteLLM, and streamed summaries. That holds for Messages API migrations from Claude Sonnet 5, Claude Sonnet 5.5, and Claude Opus 4.1, 4.5, 4.6, 4.7, 4.8, 5, and 5.5. All of these except Claude Opus 5.5 also need code that handles thinking blocks in each response and a token budget that covers them. For that narrower group, surfacing thinking or between-tool text to users means requesting summaries through `display`, written `Display` in C# and Go and `display_` in Ruby.